**Workload identity federation for Claude service accounts**

Workload identity federation lets a CI pipeline authenticate as a service account in a Claude Console organization without storing a secret. Setup has two parts: register the CI provider as a federation issuer, then add a rule that maps the provider's OIDC tokens to the service account. A service account is a non-human organization member with its own roles. In the Admin API, a Console Admin API key covers neither workload identity federation nor service accounts.